Hoping to drop the word "beta" from a launch plan, a developer at a birdwatching app considers moving her agent from `claude-sonnet-5-5` to the older `claude-sonnet-4-6`. The agent sorts a backlog of sighting notes by running many helper agents, and she supposes that an earlier model means a settled feature.

The swap wouldn't change the label. Her agent depends on dynamic workflows in Claude Managed Agents, the feature that lets an agent write a workflow, which is a program that runs many agents and combines their results. Dynamic workflows are in beta on every model, including `claude-sonnet-5-5` and `claude-sonnet-4-6`, both of which are supported. Either way, the feature needs the same beta header:

```text
managed-agents-2026-04-01
```

She can choose the model on other grounds, keep the header in place, and list the feature as beta in her plan.